Some trademarks fail on their own terms, whatever anyone else has registered. A mark may be generic, descriptive, or deceptive (including deceptively misdescriptive). It may be primarily geographically descriptive or deceptive, or primarily merely a surname. It may suggest a false connection, contain prohibited matter, or, in the case of design marks and trade dress, be functional. These eight intrinsic bars are assessed ahead of any database search in Anthropic's claude-for-legal repository, where the `/clearance` skill of the ip-legal plugin calls the step its knockout check.